**We want a Zoom Team Chat bot that posts a report on a schedule and lets managers approve or reject requests with buttons. Is there a Zoom example close to that?**

Look at `zoom-erp-chatbot-sample`, where ERP stands for Enterprise Resource Planning. The sample selection guide in the Team Chat reference of the partner-built Zoom plugin for Claude recommends it if you are building enterprise integrations, need scheduled notifications, or want approval workflows. Your scheduled report and your approve-or-reject buttons match the last two. The reference rates this Node.js sample Advanced and shows a daily 9 AM report scheduled with `node-cron`. It is at https://github.com/zoom/zoom-erp-chatbot-sample.